**Effort levels on Claude Sonnet 5, with `xhigh` and `max`**

The effort parameter, which tunes intelligence against token spend in the Claude API, has five levels on Claude Sonnet 5: `max`, `xhigh`, `high`, `medium` and `low`. The `xhigh` level means extra high effort and is the recommended setting for the hardest coding and agentic use cases. The `max` level provides absolute maximum capability and places no constraints on token spending.